`tasks/result` is a method of the experimental tasks feature in the `2025-11-25` release of the Model Context Protocol (MCP). The Tasks extension, `io.modelcontextprotocol/tasks`, removes it. SEP-2663 (created 2026-04-27) specifies that under protocol version `2026-06-30` with the extension declared, a client calling `tasks/result` MUST receive error `-32601`, Method Not Found. The extension's methods are `tasks/get`, `tasks/update` and `tasks/cancel`, and the client retrieves a task's eventual result by polling.